**Q: I maintain the allowlist of Terraform providers that our engineers may install. What exact entry do I add for Claude Platform, and where can I audit the code?**

Add `anthropics/anthropic`, with an "s" on the namespace. That Terraform Registry address is the only official Terraform provider for Claude Platform, and its code lives on GitHub in `anthropics/terraform-provider-anthropic`. Keep every similarly named provider off the list. A Terraform provider runs with the credentials of the user who runs Terraform, so a look-alike would get those credentials too. Engineers reference the official one like this:

```hcl
terraform {
  required_providers {
    anthropic = {
      source  = "anthropics/anthropic"
      version = "~> 0.3.0" # replace with the newest minor version on the Registry
    }
  }
}
```

The provider is in beta, so expect breaking changes.